**Which tools need no handler code?**

Client tools in the Claude API make your application run each call. For six others, Anthropic's infrastructure does the running: the MCP connector and the advisor, code execution, tool search, web fetch, and web search tools. Their results reach you directly, with one exception, which is when Claude calls such a tool in the same parallel group as a client tool of yours. They can also add usage-based charges. These six are the server tools.